A developer of a recipe-publishing app keeps a table with one row for each Claude API feature that the app calls, noting how data is retained. She is adding packaged formatting instructions and scripts so Claude can produce cookbook pages, and the new row is blank.

The feature is Agent Skills: organized folders of instructions, scripts, and resources, named in the Messages API `container` parameter and run through the code execution tool. Skills used through the API are not eligible for zero data retention (ZDR). Skill data is retained according to the standard policy.

Her row should therefore read "ZDR: not eligible; standard retention policy." Release status is a separate matter, since Agent Skills are a stable feature on the Claude API while still falling outside ZDR.